**Checklist: what to look for in a Lookout review**

The Claude marketplace plugin What If the Lookout Built This produces a review with five parts, as its marketplace listing describes them. A reader holding such a review can check it against the questions below, which follow the listing's order.

1. **Is there a leading indicator?** A leading indicator is a sign that appears before the result it warns about. The review should identify one, state its lead time (how long before the damage it shows up), and attach a trigger that reaches a named person.
2. **What is the cheapest working version?** The listing says that this version is built "from what is already at hand," so the starting materials are the ones already available.
3. **Who receives the first version?** In the listing's wording, the first version is "shipped to one real person nearby."
4. **Were both harms weighed?** The review sets the harm of shipping carelessly against the harm of waiting, so delay is counted as a possible harm too.
5. **Does the work fit the available time?** The measure given in the listing is one person's hours, and the review fits the work to them.

Item 1 concerns the warning, items 2 and 3 concern building and delivering a first version, and items 4 and 5 concern risk and workload. A single person figures in three of the five: the named person whom the trigger reaches, the real person nearby who gets the first version, and the person whose hours bound the work.